**Names and limits in Claude organization plugin marketplaces**

A plugin marketplace is the means by which owners on Claude's Team and Enterprise plans distribute curated plugins to their organization. A marketplace is either manual, filled by ZIP uploads, or synced from a Git repository.

**Plugin names.** A plugin's name, or slug, consists of lowercase words separated by hyphens and runs to at most 64 characters: `deployment-tools` is valid and `Deployment Tools` is not. Authors who want a readable label in the catalog set a `displayName`. Without one, the catalog shows the slug.

**Marketplace names.** Seven names are reserved and unavailable: `claude-code-marketplace`, `claude-code-plugins`, `claude-plugins-official`, `anthropic-marketplace`, `anthropic-plugins`, `agent-skills`, and `life-sciences`. Names that impersonate official Anthropic marketplaces are blocked too.

**Size and time.**

| Limit | Value |
|---|---|
| Uploaded plugin ZIP | 200 MB, enforced both client-side and server-side |
| Plugins per manual marketplace | 1000 |
| Plugins per GitHub- or GitLab-synced marketplace | 1000 |
| Sync timeout | 30 minutes per sync operation |

The plugin count applies to each marketplace separately.

**Repository hosting.** A synced repository can live on github.com, GitHub Enterprise Server, gitlab.com, or a self-managed GitLab instance. On github.com and gitlab.com its visibility must be private or internal, since public repos aren't supported. A public gitlab.com project fails with the message "Failed to create marketplace. Try again."